**Q:** When someone asks for a copy of their data, what goes into the reply that the privacy-legal plugin's dsar-response skill drafts?

**A:** Anthropic's dsar-response skill, in the claude-for-legal repository, has a template for answering the access form of a Data Subject Access Request (DSAR). Under "What we found," a table lists each category of personal data held, along with its source, its purpose and the date it is retained until. The data itself is attached, with a secure delivery note such as a password-protected archive or a secure link with expiry. The letter names the third-party processors the data is shared with, either as a list or as a link to a subprocessor page. It also tells the requester about other rights, such as deletion, correction or portability, and how to use them.